**`Marketplace "<name>" not found` after `/plugin install <plugin>@<name>`**

This Claude Code error means the install line names a marketplace, a catalog of plugins, that you haven't added. Unless the name starts with `claudeai-`, Claude Code has no index in which to look it up, and the line doesn't say where the marketplace is hosted. Ask the sender for the marketplace's source: a GitHub `owner/repo`, a git URL, or a path. Then run:

```text
/plugin marketplace add <source>
/plugin install <plugin>@<name>
```

A marketplace someone sends you is third-party, so review the plugin before you install it.